**Q: Checking my understanding of I420 before I parse Zoom frames: brightness at full resolution first, then two smaller color planes, U before V. Right?**

That is correct. As the Zoom plugin's Raw Video Capture example for the Windows Video SDK lays it out, I420 is the planar form of YUV420, meaning each component is stored as its own block. The Y plane holds luminance, or brightness, at full resolution and takes width × height bytes. The U plane follows with blue-difference chrominance, and the V plane comes last with red-difference chrominance. Each color plane is quarter resolution, occupying (width/2) × (height/2) bytes, because both its width and its height are halved.